**Q: Users of my Claude chat app sometimes wander off for a bit and come back. Is the longer prompt cache lifetime worth paying for?**

That depends on how often a turn follows a pause. The Claude API's prompt cache defaults to a 5-minute duration and also offers 1 hour. The longer option costs more to write: 2x the input price, against 1.25x for 5-minute writes.

Anthropic measured two cases. When 1 turn in 10 came after a pause, staying on the 5-minute default cost 54% more than the 1-hour duration. At 1 turn in 20, the two came out about even. Choosing 1 hour has no quality cost, so count the gaps between your own requests and decide from that share.